A logistics company runs Claude-powered dispatch agents written in several languages and wants each to send only new messages per turn. One engineer finds that `client.beta.messages.thread` doesn't exist in the installed Python package.

The feature is message threads, a beta of the Claude Messages API that keeps a conversation on the server for a short time. The thread helper, the `thread` request parameter and the tool runner's `thread` option exist only in these SDK releases or later:

| Language | Minimum release |
| --- | --- |
| Python | `anthropic` 2.2.0 |
| TypeScript | `@anthropic-ai/sdk` 1.2.0 |
| Go | `github.com/anthropics/anthropic-sdk-go/v2` v2.2.0 |
| Java | 3.2.0 |
| C# | `Anthropic` 13.2.0 |
| PHP | 1.2.0 |
| Ruby | 2.2.0 |

The engineer's Python service needs `anthropic` 2.2.0 or newer, and each of the other services has to meet the minimum in its own row.